Get Compliance Role is an endpoint in the compliance part of the Claude API. It retrieves one role that belongs to an organization. The request uses the HTTP GET method, and both the organization and the role are identified in the URL path:

```
GET /v1/compliance/organizations/{org_uuid}/roles/{role_id}
```

A successful call returns status 200 with a JSON object describing that single role, including its name, description and timestamps.